**`capability_access_all`**

`capability_access_all` is a blanket capability-access mode, an `action` value that appears on `organization` grants in the Claude API's List RBAC Role Permissions response (RBAC, or role-based access control, Roles API; Claude Enterprise organizations only). It grants every product-feature entitlement, such as `chat`, with one exception: `inference_hooks_inspection`, which a role holds only through a permission row of its own. The mode also grants no model-access entitlements.